**Do I have to stop passing enum cases to PHP setters?**

*We call things like `withAllowedCallers()` with enum cases all over our codebase. Someone said v1 of the Claude PHP SDK works with values now. Must I append `->value` to every argument?*

Your arguments can stay as they are. In v1 of the Claude API PHP SDK, which uses API version `2026-10-21`, `with()` and setters such as `withAllowedCallers()` take either an enum case or its value, as before. The difference is in storage: earlier versions kept the case you passed, while v1 keeps the case's value, matching what the property types already declare. The JSON sent to the API is identical, and objects built from a response are unchanged. Audit only the code that reads a property back and compares it with a case.